**Q: I've built comps for years, so just checking: the LTM P/E in S&P Global's earnings preview template is price over four summed quarters of EPS, not a ratio pulled ready-made?**

Correct. The report template for the earnings-preview-beta skill in the S&P Global plugin (anthropics/financial-services repository) derives the LTM price-to-earnings multiple by dividing the current stock price by Q1 + Q2 + Q3 + Q4 EPS. The appendix shows the formula with every input hyperlinked to its own reference row; in the template, the price points to `#ref-20` and the four EPS figures to `#ref-8` through `#ref-11`:

```
Price $XXX.XX / (Q1 EPS $X.XX + Q2 EPS $X.XX + Q3 EPS $X.XX + Q4 EPS $X.XX) = XX.Xx
```

The entry is labeled "S&P Capital IQ (calculated)."